Two strings reach Claude Haiku 4.5 on the Claude API, one with a date and one without. The dated string, `claude-haiku-4-5-20251001`, is the pinned snapshot. The undated string, `claude-haiku-4-5`, exists for convenience and resolves to that snapshot, which makes it an alias. A developer reviewing code that contains both forms, and wanting the rules that govern model IDs, aliases and pinned snapshots across Claude models, will find them in the Claude Platform documentation under Model IDs and versioning.